**Being pushed or being scaffolded in the law-student plugin**

Some students learn from hard questions and pushback, and others from a clear explanation followed by self-testing. Anthropic's claude-for-legal law-student plugin offers a style for each. The Socratic one, which doesn't give the answer, is called "drill-me". The one with less pressure and more scaffolding, where checking questions come after the explanation, is "explain-to-me". A student can switch per session, but a default is set during the roughly 2-minute "key question", Part 2 of `/law-student:cold-start-interview`.